To keep requests lean, the builder of a garden-center assistant wrote a keyword matcher. It reads each customer message and sends Claude Sonnet 5.5 only the few tools that seem relevant, out of a long catalog for stock, delivery and plant care. The `tools` array therefore differs from turn to turn.

That is a problem on Claude Sonnet 5.5, a model with preserved thinking: a thinking block's `signature` records the set of `tools` that produced it, and a changed set fails the match, so the reasoning is dropped or the request errors. The Claude Platform feature for finding tools in a catalog is the tool search tool, which covers both `defer_loading` and the search itself. It is the place to start when replacing the matcher, and a replay of real conversations afterward shows whether the breaks have stopped.